Kwame is a backend developer writing error handling for an admin tool. When Anthropic refuses to turn off an API because a feature depends on it, he wants his code to recognize that case from structured data instead of matching on message wording.

The Claude API's `compliance_api_in_use` error, returned with HTTP status 400 when the Compliance API can't be disabled because the organization has a feature that requires it, carries a `details` field. Its type is `ComplianceAPIInUseErrorDetails`, an object containing `error_code: "compliance_api_in_use"`:

```json
{"error_code": "compliance_api_in_use"}
```

Kwame's handler reads `error_code` inside `details` and compares it with `"compliance_api_in_use"`. On a match, the tool shows the error message to the administrator, because that message names the feature that requires the Compliance API.